An analyst at an insurance software firm, Ingrid, has edited a saved helper agent several times. She needs to see exactly which revision her coordinating agent's generated programs will use.

In the Claude Managed Agents beta Agents API, the `BetaManagedAgentsMultiagentWorkflowsEnabled` object answers this. It describes an agent that can start workflow runs, and its `predefined_agents` field holds the saved agents that a run's plan (the program that the agent writes) can use. The field is an array of `BetaManagedAgentsAgentReference` objects, and each is resolved to a specific version. A reference has three fields: `type`, which is `"agent"`, an `id` string, and a `version` number in int32 format.

```json
{"type": "agent", "id": "<agent ID>", "version": 3}
```

Ingrid finds the entry whose `id` matches her helper and reads its `version`.